**Is there a time limit on compiling a big schema?**

*We have a huge schema for Claude structured outputs and honestly wouldn't mind waiting a long while for it to be processed. Will the Claude API keep working on it for as long as it takes?*

It won't. The API enforces a compilation timeout of 180 seconds as a final limit. Compilation is the step in which the API processes your JSON schemas, and more complex schemas need more time for it.

Passing the explicit check, which counts the tools with `strict: true` in the request, doesn't protect you: schemas that produce very large compiled results might still hit the timeout. The fix is the same as for the 400 error `Schema is too complex for compilation.`, which is to reduce your schema's complexity.